# Troubleshooting: long replies and shrinking reasoning on the Claude API

**Symptom: a simple decision takes most of a minute.**

Check the output token count. A request with no stated format lets the model narrate its way to the answer. Describe the output shape in the system prompt, with an example if possible. In this Python line, `MEMO_SYSTEM` is the existing system prompt and `TWO_LINES` is a string showing the format, a decision followed by a one-sentence reason:

```python
shaped = f"{MEMO_SYSTEM}\n\nRespond in exactly two lines and nothing else:\n{TWO_LINES}"
```

Anthropic's November 2026 latency cookbook, which uses Opus 5.5 at medium effort as its baseline, measured this change on an insurance claim decision:

| Prompt | Done | Output tokens | Of which thinking |
|---|---|---|---|
| Free-form | 46.4s | 4,913 | 2,083 |
| Two lines asked for | 4.9s | 433 | 296 |

Apply the fix anywhere the model produces more text than a person or program reads. Timings depend on service conditions and may not replicate exactly.

**Symptom: after asking for brevity, thinking tokens fell as well.**

The last column of the table shows the same effect: requesting a brief answer shortened the reasoning before it. For a task that needs deep reasoning but a small output, control the two separately. Use structured outputs for the answer; this feature constrains the response to a JSON schema sent in `output_config.format`, enforcing a shape instead of asking for one. Set how much the model thinks with the effort setting.

**Symptom: the first structured request is slow.**

A new schema takes longer on first use, because the API converts it into rules limiting what the model can write. Those rules stay cached for 24 hours after last use, so keep the schema stable.